**`threw while drawn` in a Claude Code `ui.render` line**

A `threw while drawn:` line names the render site, the place in Claude Code's interface being drawn, followed by the error:

```text
first-mod: ui.render (ToolUse) threw while drawn: <error>; the engine drew its own
```

Claude Code hit that error either while drawing the tree that the mod's `ui.render` hook returned, or while drawing the site from the `props` the hook passed to `next`. The ending `the engine drew its own` says the site shows Claude Code's usual content. Read the error and correct the value in the hook that caused it.